**Thinking on, thinking off, or a rejected request**

A developer calling Claude Sonnet 5 through the Claude API who wants adaptive thinking needs to send nothing extra, since it runs by default when no thinking setting is present. One who wants no thinking must ask for that explicitly:

```text
thinking: {type: "disabled"}
```

A developer who tries to set a manual token budget with `thinking: {type: "enabled", budget_tokens: N}` receives a 400 error instead of a response. All three cases depend on the `thinking` field.